**Precision, recall and the reporting bar in Claude Opus 4.8 code review**

Two numbers describe an automated code reviewer. Recall is the share of real bugs that it reports. Precision is the share of its reports that are real bugs. The F1 score combines the two.

In internal evals, Claude Opus 4.8 scores higher than prior models on both recall and precision, and it is meaningfully better at finding bugs. A measured score, however, counts only what the model reports, and reporting is a separate act from finding. The prompt sits between the two.

Suppose that the harness (the prompts and code wrapped around the model) was tuned for an earlier model and contains a line such as "only report high-severity issues," "don't nitpick," or "be conservative." Claude Opus 4.8 might honor that line more faithfully than the earlier model did. It can examine the code just as thoroughly, spot a bug, decide that the bug falls under the stated bar, and stay silent about it. Lower-severity bugs are the ones most often withheld. Precision typically climbs and measured recall can fall, which likely reflects the harness and not a loss of capability.

When Claude Opus 4.8 must apply a bar itself in one pass, the wording of the bar needs to be concrete. A qualitative word such as "important" is the thing to replace:

```text
report any bugs that could cause incorrect behavior, a test failure, or a misleading result; only omit nits like pure style or naming preferences.
```

Whether a new wording helps is a question for measurement. Iterate on the prompt against a subset of your evals or test cases, and check for gains in recall or F1 score.